**Can I adjust the spending cap on a Managed Agents session while it's still working, or do I have to stop it first?**

There's no need to stop it. The `budget` parameter of the Claude API's beta Update Session endpoint (`POST /v1/sessions/{session_id}`) is accepted in any status other than terminated. It holds the session's enforced spend ceiling and gives you three choices:

- Send an object to replace the budget, provided the session was created with one.
- Send `null` to remove the budget.
- Leave `budget` out to keep what's there.

Removal looks like this:

```json
{ "budget": null }
```

Be careful with that option, because a removed budget can't be added back. A session created with no budget can't be given one either.